`.rate_limits.list()` on `client.beta.organization` reports an Anthropic organization's rate limits through the Claude Admin API, and `.workspaces.rate_limits.list()` does so for one workspace. Both lists have supported pagination since launch, so a single response may be partial. In the Python SDK, iterating the result fetches additional pages, just as it does for members or workspaces.

```python
for entry in client.beta.organization.workspaces.rate_limits.list("wrkspc_..."):
    print(entry)
```